**Why a test in a direct message fails**

Priya runs IT for a furniture importer. She has just finished letting Claude read the company's Google Cloud storage without a stored key. To avoid cluttering a shared Slack channel, she tests it in a direct message with `@Claude`, and it doesn't work.

Her setup may be fine, because the problem is where she tested it. She built a Google Cloud identity connection, one of Claude Tag's federated connections, in which Claude exchanges a short-lived identity token for Google access. Federated connections work only in agent sessions, such as a Slack channel. A direct message with `@Claude` is a personal session, so a test from there won't work.

Priya should go to a channel where the connection's access bundle applies, start a new thread, and ask `@Claude` to run the test there.